Each time the engineers show results for their scheduling agent, a project sponsor watches approvers ask for something more, and the launch date slides again.

Anthropic's forward deployed engineering (FDE) team says a bar that keeps moving is a common reason a go-live is delayed. Its December 7, 2026 playbook recommends agreeing the acceptance criteria, meaning everything approvers will judge the agent on, in writing with the teams who will sign off, before the build starts.

Specific quality targets are a starting point. They are adjusted once real experiments have run on real data, since it is often hard to know what is achievable before then. The targets are then locked before production testing. The agreed bar is "a gate for go-live, not a ceiling," so the team can continue improving the agent after it is live.